Ramp limits and usage tiers both constrain throughput on Claude Platform on AWS. A ramp limit caps how fast an organization's token usage on a model can grow. A usage tier is a fixed step that pairs rate limits with a monthly spend cap, and moving to a higher tier raises the two together. Anthropic manages rate limits for this platform directly, so they are not handled through AWS quota systems.